After a user of a standup-summary tool clicks "Connect Slack", the Go backend receives an OAuth token and needs somewhere to put it so that the agent can use it. With Claude Managed Agents, the token becomes a credential inside a vault, the container that holds logins for MCP servers. The call in the Go SDK's beta namespace is `client.Beta.Vaults.Credentials.New`, and the vault's ID comes right after the context as a positional argument:

```go
credential, err := client.Beta.Vaults.Credentials.New(ctx, vault.ID, anthropic.BetaVaultCredentialNewParams{
    DisplayName: anthropic.String("Alice's Slack"),
    Auth: anthropic.BetaVaultCredentialNewParamsAuthUnion{
        OfMCPOAuth: oauthParams,
    },
})
```

The variable `oauthParams` is a `*anthropic.BetaManagedAgentsMCPOAuthCreateParams` carrying the MCP server URL, the access token, its expiry and the refresh settings. The credential's `DisplayName` is wrapped in `anthropic.String`. `Auth` is a union, and `OfMCPOAuth` selects the OAuth variant for MCP servers.